**Q: If I attach a customer-managed key to one workspace, does Access Transparency flip on for the whole org?**

It turns on for that workspace, permanently. Access Transparency, which records Anthropic personnel access to covered data, activates one workspace at a time, and the triggers depend on where you use Claude:

- **Claude Platform or Claude Models on Google Cloud (Anthropic managed):** turning on Enterprise Frontier Safeguards (EFS, in beta), attaching a customer-managed key, or turning off Anthropic Human Review for the workspace.
- **Claude Platform on AWS:** turning on EFS for the workspace or attaching a customer-managed key to it.

Companies that offer EFS to their customers have an exception on any of these platforms: different Access Transparency rules apply, but only in the organization that carries their customers' traffic.